In early June 2026, a sports site that generates live match commentary reviews its setup. It pays extra for quicker text from Claude Opus 4.6 and is also weighing a move of its traffic to Google Cloud.

Both plans were affected by changes of May 28, 2026, to fast mode, the Claude option for faster output token generation at premium pricing. Fast mode for Claude Opus 4.6 was deprecated that day, with removal approximately 30 days after launch, and users were directed to migrate to fast mode for Claude Opus 4.8 or Claude Opus 4.7. Fast mode for Claude Opus 4.8 became available the same day as a research preview on the Claude API only. The site therefore had to leave Claude Opus 4.6 fast mode soon, and choosing Claude Opus 4.8 fast mode meant keeping those requests on the Claude API.